Replacing your own CA is the task that a Claude Enterprise MCP tunnel on the **Your own CA** certificate option needs done more than 90 days ahead of the certificate authority's expiry. The expiry date is displayed on the tunnel's page in claude.ai, so count back from it and set a reminder. That page's warning arrives only 30 days before expiry, well after the replacement should have happened. Deploy the new CA before an Owner revokes the old one.